**Creating breakout rooms from an iOS app**

An iOS app that needs Zoom breakout rooms can ask for them by count or by name. Passing `3` to `createBreakoutRoom:completion:` produces three rooms, while passing `@"Engineering"` to `createBreakoutRoomWithName:completion:` produces one room under that name. The app learns whether a call failed by checking the `NSError` handed to its completion block. According to the meeting-sdk skill of the partner-built Zoom plugin (anthropics/knowledge-work-plugins), both methods belong to the Zoom iOS Meeting SDK's creator helper, `MobileRTCBOCreator`, held below in `boCreator`.

```objc
[boCreator createBreakoutRoomWithName:@"Engineering" completion:^(NSError *error) {
    // Handle result
}];
```